**Did the October 7, 2026 host rule change my agent's browsing?**

The answer depends on two properties of the Claude Managed Agents environment. If it is self-hosted, the rule does not touch `web_fetch` or `web_search`. If it uses `unrestricted` networking, those tools are likewise not limited by it. The one combination where `allowed_hosts`, the environment's host list, began to constrain both web tools on that date was a cloud environment running with `limited` networking.